**Output shape design: what goes at the top**

An output shape, the form a Claude API prompt or tool schema sets for the answer, decides order as well as length. The rule for order is to put what the user acts on first. Claude writes output tokens one at a time, so the beginning of a response is produced before the rest, and placing the actionable part there makes those early tokens useful. Like any change to the shape, a reordering should be validated on the application's eval.